Nearly every time Aiko deploys her mobile app's backend, she sends the newest build to staging. Typing both values each time is tedious, but she still needs to override them now and then.

For optional arguments in a Claude Code slash command, the advanced-workflows reference of the command-development skill uses shell-style default syntax. That skill is part of the plugin-dev plugin in Anthropic's claude-plugins-official repository. The template:

```markdown
---
description: Deploy with optional version
argument-hint: [environment] [version]
---

Environment: ${1:-staging}
Version: ${2:-latest}

Deploying ${2:-latest} to ${1:-staging}...
```

Here `${1:-staging}` stands for the first positional argument, falling back to staging when it is missing, and `${2:-latest}` does the same for the second argument with latest. Aiko can run the command bare for her usual case and supply an environment and version only when she wants something different.